**`s3:GetObject` scope for EFS Transcripts and Safety Cases**

`s3:GetObject` lets a teammate read Transcripts and Safety Cases in an Amazon S3 bucket used for Enterprise Frontier Safeguards (EFS, beta). Allow it under `transcripts/`, `review-cases/`, `review-responses/`, `review-summaries/`, and `review-notices/`. Pair it with `s3:ListBucket` on the bucket, limited to those prefixes by an `s3:prefix` condition, and with `kms:Decrypt` on the key. These go in your own users' IAM policies, and nothing the setup file creates has to change. Keep S3 access off every other prefix.